Attention, which builds AI agents for sales teams, tested several leading models before it chose Claude as its reasoning engine. Tone decided the comparison, because sales reps do not use outputs that sound robotic. Stewart White, the company's VP of Growth, said in Anthropic's case study: "Claude was the only model that consistently produced warm, empathetic, and human-sounding outputs right out of the box." Attention went on to integrate Claude Haiku, Sonnet and Opus.